**Q: I'm new to Claude Code. When I come back from a coffee break there's a one-line summary of my session in the terminal. Did I turn that on by accident?**

You didn't. That line is the session recap, which Claude Code shows when you return to the terminal after a few minutes away. The setting behind it is `awaySummaryEnabled`, a Boolean allowed in any settings file (user, project, local, or managed). It is unset by default, and unset means the recap is on.

With `true` you see the recap, and with `false` Claude Code shows none. One exception holds regardless of the value: Claude Code never displays the recap in non-interactive mode.